**Safe procedure for moving deployments to a new agent**

*What's the right sequence for retiring an agent managed by the Anthropic Terraform provider while keeping its deployments?*

Use two applies, since destroying an agent permanently archives whichever deployments it still has.

For the first apply, make three edits:

1. Add a resource block for the new agent.
2. Change each deployment's `agent` argument to refer to the new agent. Where that argument sets `version`, update the version as well.
3. Set `deletion_protection = false` on the old agent.

Apply those together and confirm that the apply succeeded. For the second apply, delete the old agent's resource block and run `terraform apply` again. By then the deployments point at the new agent. Combining both stages archives them, because Terraform destroys the old agent first by default.